Brewers at a craft brewery ask a tablet app about mash temperatures and cleaning steps all through a shift. Behind the screen, a TypeScript service glues the brewery's process handbook, around 50KB, onto each question as one long user message, and pays for the handbook in full every time.

Sending the same large text to the Claude API over and over is the case that prompt caching is meant for. The arrangement has three pieces: the handbook moves into the `system` parameter, the brewer's question stays in `messages`, and the request sets `cache_control`.

```typescript
const response = await client.messages.create({
  model: "claude-opus-5-6",
  max_tokens: 16000,
  cache_control: { type: "ephemeral" },
  system: handbookText,
  messages: [{ role: "user", content: "How long is the kettle rinse?" }],
});
```

This is automatic caching, where the last cacheable block gets cached. Request one is full price; subsequent requests are cheaper for the cached portion, by an amount that varies with the model.